**Values that contain colons, extra remarks and gaps in Claude extraction output**

A value like "10:30" survives intact if each line of a cited "field: value" answer from the Claude API is cut only at its first colon. Spaces around the resulting name and value are trimmed. A line with no colon is ignored, and so is a line whose name was never requested, for example a closing note. Gaps need attention too: the API does not promise that each field receives a value, nor that it receives a citation. The final parsing step is therefore a check that every requested field has a value and one or more `citations`.